Four columns make an uploaded CSV usable for a cash flow forecast: a date, an amount, a type marking income or expense, and a description. Their names do not have to match exactly. Ambiguous columns are handled by showing the user the header row and asking them to confirm how it maps. These are the CSV requirements of cash-flow-snapshot, a skill in Anthropic's Small Business plugin.